A bootcamp graduate named Tomás has his first ticket: build a web page that runs diagnostics for a Zoom integration. He isn't sure whether to fire off every check at once or set something up first.

The Probe SDK validation notes in the partner-built Zoom plugin for Claude (repository anthropics/knowledge-work-plugins) settle the order. Checked against the `zoom/probesdk-web` sample, they list the confirmed lifecycle of the Zoom Probe SDK as "`Prober` initialization followed by staged diagnostics."

For Tomás, that means two steps in sequence. He initializes `Prober` first, and only then runs the diagnostics, in stages. The diagnostic methods named in the same notes are `diagnoseAudio` and `diagnoseVideo`, which are targeted checks, and `startToDiagnose`, which is the comprehensive network probe.